Code, in Anthropic's view, is a general-purpose interface through which agents can do almost any digital work. According to its January 22, 2026 article on Agent Skills, the industry initially embraced domain-specific agents: one for coding, one for research, one for finance, one for marketing, each seeming to need its own tools and scaffolding. As models improved in intelligence and agent capabilities progressed, Anthropic converged on a different approach and now builds general agents that work through code.